A museum's ticketing developer runs an integration that invites new gallery staff to the museum's Claude Enterprise organization. The colleague who created its credential is about to be given a lesser role, and the team lead hopes this will also strip the integration of its power to invite and remove people.

It won't. The credential is an Enterprise Admin API key, and downgrading its creator's role changes nothing about it. The key stays active with its original scopes, the permissions it was given when it was created. If it holds `write:members`, which member and invite `POST` and `DELETE` endpoints need, it keeps that scope after the downgrade, because Admin API keys belong to the organization rather than to a user.

To retire that access, the team acts on the key itself: create a replacement key, switch the integration to it, and then delete the old one.